Two agents power a board-game price tracker. The first receives links to product pages at a handful of known shops and extracts prices. The second scouts for shops the team has never heard of. The developer planned to give both full web access for simplicity.

Claude Managed Agents splits web access into two tools within `agent_toolset_20260401`, and each should get `enabled: true` only where the job needs it. `web_fetch` fetches content from a URL, which suits the price extractor. `web_search` searches the web for information, which is how the scout finds pages.

The extractor's `configs` look like this:

```json
[
  { "name": "web_fetch", "enabled": true },
  { "name": "web_search", "enabled": false }
]
```

Because its shops are known in advance, they belong in `allowed_domains`, and also in the environment's `allowed_hosts` if networking is `limited`. The scout enables `web_search`, adding `web_fetch` only if it must read the pages it finds.